A developer maintains a contract-drafting assistant and wants to see whether a more capable Claude model handles the hardest clauses better. The plan is to swap Claude Fable 5.2 into the test harness over lunch and compare results by the afternoon.

One check comes before that trial. Some Claude models carry data retention requirements, and Claude Fable 5.2 is one of them. The requirements are attached to particular models, so experience with the assistant's current model doesn't tell the developer what applies to a new candidate.

The order of work on Claude Platform is therefore to look up the candidate model's data retention requirements first and run the trial afterward. Once the check is done, the developer can compare Claude Fable 5.2 with the current model on cost per completed drafting task, using the assistant's own traffic.